**One definition for both the TypeScript type and the agent's schema**

To have an agent return a feature plan whose shape matches a TypeScript type, write the shape once and derive two things from it. A Zod object named `FeaturePlan` supplies the static type through `z.infer<typeof FeaturePlan>` and the JSON Schema through `z.toJSONSchema(FeaturePlan, { target: "draft-7" })`. That schema reaches the TypeScript Claude Agent SDK's `query()` function by way of the `outputFormat` option, which turns on structured outputs.

```typescript
import { z } from "zod";
import { query } from "@anthropic-ai/claude-agent-sdk";

const FeaturePlan = z.object({
  summary: z.string(),
  steps: z.array(
    z.object({
      step_number: z.number(),
      description: z.string(),
      estimated_complexity: z.enum(["low", "medium", "high"])
    })
  )
});
type FeaturePlan = z.infer<typeof FeaturePlan>;
const schema = z.toJSONSchema(FeaturePlan, { target: "draft-7" });

try {
  for await (const message of query({
    prompt: "Break dark mode support for a React app into implementation steps.",
    options: { outputFormat: { type: "json_schema", schema } }
  })) {
    if (message.type === "result" && message.subtype === "success" && !message.is_error && message.structured_output) {
      console.log(message.structured_output);
    }
  }
} catch (error) {
  console.error(`Session ended with an error: ${error}`);
}
```